A Claude Enterprise member who can open Plugins & skills in Organization settings but finds no Add menu, no availability settings, and no controls for approving or denying publish requests has a custom role with view-only access to that area. The admin permission involved is Libraries. Setting it to View makes that page read-only, while Manage gives read and write access. The Connectors page in Organization settings depends on the same Libraries permission, at View or Manage.